Serving several Managed Agents sessions at once in the claude-quickstarts poller demos means launching additional `start.sh` processes, since each poller handles a single session at a time. The cause is that the `ant` CLI ends a work item as soon as `on-work.sh` returns, which forces that script to remain attached to the session's container. The container exits once the agent has been finished for 60 seconds, at which point the log shows `session idle after end_turn ...; stopping`.